**Q: We self-host the audio/video libraries for our Zoom web Meeting SDK integration. I believe `assetPath` is the Component View option that points the SDK at them. Correct?**

Yes. In Component View, the embeddable integration of the Zoom Meeting SDK for Web, `assetPath` is a string option of `client.init()` that sets a custom path for AV libraries when self-hosting. The zoom-meeting-sdk-web skill, part of the partner-built Zoom plugin in Anthropic's knowledge-work-plugins repository, groups it with a second string option, `webEndpoint`, under a comment for ZFG, which stands for Zoom for Government:

```javascript
await client.init({
  zoomAppRoot: HTMLElement,      // Container element
  // For ZFG
  webEndpoint: string,
  assetPath: string,             // Custom path for AV libraries (self-hosting)
});
```

Both sit alongside `zoomAppRoot`, the one option the skill marks as required.